Claude for Microsoft 365, when managed from the Enterprise Admin Console, needs the network to allow the add-in's third-party platform domains plus these:

- `claude.ai`
- `assets-proxy.anthropic.com`
- `api.anthropic.com`
- `hcaptcha.com`
- `*.hcaptcha.com`
- `challenges.cloudflare.com`

An organization with single sign-on also allows `api.workos.com` and `sso.claude.com`. Where IP allowlisting for Claude is in use, the allowlist has to contain the public IP addresses that members connect from.